Every new hire on Oskar's mobile games team gets a briefing on how the project is organized and which conventions matter. As tech lead, he wonders how to give an AI coding agent the same grounding.

One part of Anthropic's "Claude Code: Foundations" webinar is devoted to teaching Claude Code how a codebase works, and it covers three kinds of tools. The file `claude.md` acts as the project briefing. Two commands manage context:

```
/init
/clear
```

Skills, plugins and sub-agents make up the third group, and they encode a team's standards and best practices.

Oskar's needs line up with that division. His onboarding briefing has a counterpart in `claude.md`, his team's conventions belong in skills, plugins and sub-agents, and `/init` and `/clear` are what the webinar presents for managing context.